**Q: Once authentication is done, what does the Claude Code GitLab job for Google Cloud's Agent Platform actually run, and when?**

The example job for Claude Code in GitLab CI/CD (beta) runs when the pipeline source is `web`. Its script has two steps:

```yaml
rules:
  - if: '$CI_PIPELINE_SOURCE == "web"'
script:
  - /bin/gitlab-mcp-server || true
  - >
    CLOUD_ML_REGION="${CLOUD_ML_REGION:-us-east5}"
    claude
    -p "Task: ${AI_FLOW_INPUT:-'Review and update code as requested'}"
    --permission-mode acceptEdits
    --allowedTools "Bash Read Edit Write mcp__gitlab"
    --debug
```

First comes `/bin/gitlab-mcp-server`, with `|| true` so that a failure there doesn't stop the job. Then `claude` runs with inline instructions from `-p`, taken from `AI_FLOW_INPUT` or the fallback text. The region falls back to `us-east5`. Flags may vary by Claude Code version, so run `claude --help` in your job to check.